**Commit log, with reasons: updating a PHP uploader for the Claude Files API**

These four commits touch a class that uploads meeting transcripts with the Anthropic PHP SDK so that Claude messages can reference them by ID.

**1. Stop sending `files-api-2025-04-14`.** That beta header dates from when the Files API was in beta. The API is out of beta, so uploads now go through `$client->files` with no header. The SDK requirement rises to 0.43.0, the earliest version that supports this.

**2. Read `expiresAt` from headerless responses.** Requests that carry the beta header get `expiresAt` back only for files that have an expiry. Without the header, a non-expiring file reports `null`, so the admin page can tell the two cases apart:

```php
echo $file->expiresAt?->format(DATE_ATOM) ?? 'no expiry', "\n";
```

**3. Add a one-week lifetime to new uploads.**

```php
use Anthropic\Core\FileParam;

$file = $client->files->upload(
    file: FileParam::fromResource(fopen('meeting.txt', 'r'), contentType: 'text/plain'),
    expiresInSeconds: 604800,
);
```

`expiresInSeconds` counts whole seconds from the upload and must fall between 3,600 (1 hour) and 7,776,000 (90 days). The planned "extend expiry" button is dropped, because the value cannot be changed after it is set.

**4. Reword the label "deleted after 7 days" to "unavailable after 7 days".** An expired file cannot be used any longer, since a message that references it fails. Expiry does not guarantee deletion, however. Before the team depends on it for data handling, someone has to read the File expiration section at `https://platform.claude.com/docs/en/build-with-claude/files.md`.